Imagine that a Claude Managed Agents (beta) agent is halfway through writing a script when the Rust client loses its server-sent events (SSE) stream. A newly opened stream carries only later events, so it cannot replay what was missed. The client reopens the stream first with `events.stream(&session.id).await?`, then fills the gap from the session history with `events.list(&session.id).auto_pager()`, passing over event IDs that it has handled before. Here `events` is `client.beta().sessions().events()`. This sequence is called lossless stream reconnect.